**Q: As I understand it, in the claude-for-manufacturing consolidated dataset a row whose timestamp has no resolvable time zone can still be counted, just not lined up against other events. Is that correct?**

Yes. The `as_of` column records when the originating system recorded the row, as a timestamp with a zone. If `as_of` cannot be resolved to a zone, the plugin's consolidated dataset contract makes the row usable for counting but not for correlating.

A missing unit is handled in a similarly partial way. When a row has no `uom`, the unit-of-measure column, the skill reading the dataset reports the quantity, refuses to aggregate it, and says why it refused. In both cases the row stays in use for the purposes its data can support.